The Claude for Nonprofits plugin was introduced in Anthropic's article "Expanding Claude for Nonprofits," dated Oct 26, 2026. The article described the plugin as new and said it brings new skills to every verified nonprofit organization. According to Anthropic, the plugin takes on the operational work that stretches small teams, and the company named three areas for that work: fundraising, marketing and hiring.